**A two-tool agent without a YAML file**

For an agent on `claude-opus-5-6` that has both the agent toolset and a documentation search tool of your own, a single terminal command is enough. Each tool gets its own flag: the toolset is identified by `type: agent_toolset_20260401`, and the custom one supplies `name`, `description` and `input_schema`. The command is `ant beta:agents create` (beta) in Anthropic's `ant` CLI:

```sh
ant beta:agents create --name "Research Agent" --model '{id: claude-opus-5-6}' \
  --tool '{type: agent_toolset_20260401, default_config: {permission_policy: {type: auto}}, configs: [{name: web_fetch, enabled: false}, {name: web_search, enabled: false}]}' \
  --tool '{type: custom, name: search_docs, description: Search the docs, input_schema: {type: object, properties: {query: {type: string}}}}'
```

Switch both web entries to true if the agent needs the web.